**`is not False` looks unpythonic to me. Why would anyone test `fallback_has_prefill_claim` that way instead of plain truthiness?**

The two tests disagree when the flag is missing. In fallback credit recovery (a Claude API beta, header `fallback-credit-2026-07-01`, in which a refusal's token discounts a retry on another model), `fallback_has_prefill_claim` in `stop_details` decides whether to try continuing the refused partial response. Some cloud platforms can omit it. A truthiness test would treat the omission as "no" and drop the continuation, while the intended rule skips it only on an explicit `false`:

```python
details = response.stop_details
token = details.fallback_credit_token
if token:
    if details.fallback_has_prefill_claim is not False:
        attempts.append(([*messages, continuation(response.content)], token))
    attempts.append((messages, token))
```

In this snippet, `attempts` is the list of retries, and `continuation` is your helper that wraps the partial content as an assistant message.